To stop an agent in Claude Managed Agents from spawning session threads, a developer gives its subagents setting the type `"disabled"`:

```json
{ "type": "disabled" }
```

Using `"enabled"` as the type instead grants the agent the ability to spawn those threads. These two values are the variants of the multiagent subagents setting, which the beta Agents API defines as `BetaManagedAgentsMultiagentSubagentsParams`.